**`sandbox deny path on another computer is not enforced`**

`sandbox deny path on another computer is not enforced` warns that a path in Claude Code's sandbox deny rules is located on another computer and that the denial isn't in effect. The plural wording is `Sandbox deny paths on another computer are not enforced`. To list the affected paths and see how to block them, run this command from your project folder:

```bash
claude doctor
```